**The email Attribute Statement and Identity Provider metadata for Claude SSO**

The `email` Attribute Statement is a required entry in the Okta SAML app for Claude single sign-on (SSO). Under Attribute Statements, the admin adds an attribute named `email` with the value `user.email`. After that, the admin downloads the Identity Provider metadata XML from Okta and uploads it, when prompted, in the WorkOS setup flow, the SSO setup that runs in Claude's Identity and access settings. Both tasks apply to Team plans, Enterprise plans, and Console organizations configuring SAML.